Last month a wedding caterer texted herself a supplier's quote. Today she set up texting with her Claude Code assistant, and she wonders whether it can look back at anything sent before this morning. With the iMessage plugin for Claude Code it can reach older messages, because history is not limited to what arrived since the server started.

The plugin, which is macOS only, reads `~/Library/Messages/chat.db` directly. That file serves three jobs: history, search and detecting new messages. History and search are direct SQLite queries against `chat.db`, so they cover the full history, including messages that predate the installation. Sending takes a different route: when the assistant answers her, the plugin uses AppleScript to send the reply through Messages.app.